**Troubleshooting: Claude Tag says a model isn't available**

*Applies to:* Claude Tag, which is Claude in Slack, on Team and Enterprise plans. It isn't offered on Free, Pro, Max, or Ultra plans or for third-party deployments.

*Symptom.* You asked Claude to switch a Slack thread to a particular model, and Claude answered that the model isn't available.

*Cause.* The model you named isn't on the list your organization can use. Anthropic maintains the models on offer, and your organization's settings cut that offering down to a smaller allowed set. A request for anything outside the set is turned down.

*State of the thread.* No switch took place. The conversation continues on the model it was using before you asked. The footer of each reply names the model that handled it, so you can confirm this on the next reply.

*"My own account has access to that model."* In a channel, personal access doesn't change the outcome. Claude Tag applies the organization's allowed list there no matter which models your individual account can reach.

*Fix.* Find out what is currently allowed by asking in the same thread:

```text
@Claude what models can I use here?
```

Choose a model from Claude's answer and request it by name. You can also name a family instead of a version, as in "use the latest Opus here", and Claude moves to the newest model of that family your organization offers. After a successful switch, the acknowledging reply still shows the previous model in its footer, and the new model appears in the footer of the reply after it.